**My worker restarted during a Claude Managed Agents session with async tools. It reopened the stream, listened for new events only, and one tool call has been hanging since. Why?**

The agent likely made that call while your worker was down, and a call keeps waiting until it has a result. With async tools (beta), a reconnecting client can't skip earlier events: it must answer the calls made during its absence.

Plan for this, because a stream can drop, and the server can end it without an error after several minutes with no event. Record each call's ID before you start it and its result before you send it, in storage that outlives the client. That record helps you run each call only once after a restart.